A game developer leaves Claude Code running on his workstation and steers it from his phone while waiting at the dentist. He added a variable and a setup script to his cloud environment earlier, yet the session he is steering shows no sign of either.

The explanation is that he is using Remote Control, and Remote Control sessions don't use a cloud environment at all. Remote Control connects the web and mobile interfaces to a Claude Code session on the user's own machine, and that session works with the machine's network and files. Whatever he needs there has to exist on the workstation itself. To get the variable and setup script he configured, he should start a cloud session instead, since every cloud session runs in a cloud environment.